**With prompt caching on, Claude stops receiving my old context each turn, right?**

Not quite. Your requests still resend the conversation. Claude's prompt caching changes the billing and the speed of that repeated part. The cached prefix is charged at the cache-read rate in place of the input price. That rate varies by model and is a tenth of the input price or lower, and cached content also processes faster. Each turn pays the cache-write rate, 1.25x the input price, just for the content it adds.

By default the cache lives for 5 minutes. Turns in an agent loop typically come seconds apart, well inside that window, so most tokens on every turn earn the discount.